**My `claude://code/new` link opens the composer on my iPhone, but the repository isn't selected. I assumed I got the capitalization wrong.**

Capitalization isn't the cause, since the `repo` parameter is case-insensitive. In the Claude mobile app on iOS or Android, this optional parameter pre-selects a GitHub repository written in owner/name format, with the slash URL-encoded as `%2F`:

```
claude://code/new?repo=anthropics%2Fclaude-code
```

Check whether the repository is in your connected GitHub account. When it isn't, the app ignores `repo`. Also confirm that the value includes both the owner and the name and is URL-encoded. These Code links need Claude Code access on the account to work at all.